A school's technology coordinator is writing plain-language notes on an extension that staff want, and five requested permissions mean little to him. The extension is Claude in Chrome, which lets Claude work on websites in Google Chrome on paid plans. All five are required to install and use it:

- `sidePanel` lets Claude appear as a panel on the side of the browser.
- `storage` saves preferences so they remain after the browser is closed and reopened.
- `unlimitedStorage` lets Claude store more data locally, such as complex workflow instructions, beyond Chrome's normal limits for extensions.
- `declarativeNetRequestWithHostAccess` lets the extension identify itself to Anthropic's servers, which helps Anthropic understand usage and troubleshoot issues.
- `nativeMessaging` will let the extension integrate with other Anthropic products on the computer, like Claude Desktop or Claude Code, once Anthropic enables that capability.